**Worked example: which sessions get reviewed in the first days of risk detection**

A logistics company runs self-hosted Claude Managed Agents and has used its agents for several months before risk detection runs for the first time. Risk detection works in checks. A check goes through agent sessions and reviews them, and every review is a call to Claude Haiku 5.5. The sessions that fall into a check therefore determine what the model is called on.

*Day 1, the first check.* The lookback window is 28 days. A session from three weeks ago is inside that window and is reviewed. A session from two months ago is older than 28 days, so the first check does not cover it.

*Day 2, the daily check.* From this point, checks run daily and are incremental. The check takes the sessions that are new since the previous check, along with those that have changed since then. Suppose the agents opened 40 new sessions overnight and 5 older sessions changed. The daily check covers those 45 sessions. A session that was reviewed on day 1 and has not changed is neither new nor changed, so it stays out.

*Day 3.* The same rule applies, now measured from the day 2 check.

An administrator who opens the **Risk detection** page sees the cost of the last completed check. Right after day 1, that figure describes the review of up to 28 days of history. Once the day 2 check completes, the figure describes the review of the 45 new and changed sessions. The two numbers cover different spans of activity and should be read with that in mind.